An administrator who wants Claude Code to run the organization's commands on developers' computers, with no prompt asking each developer first, can deliver them centrally. This works for organizations that manage Claude Code in the terminal from the Enterprise Admin Console, on version 2.1.336 or later. The commands go into the JSON on the console's **Claude Code** page and arrive as managed settings. Two keys carry them: `hooks` for hook commands and `statusLine` for the status line.